At an online print shop, buyers describe a job in chat and Claude, through the Claude API, asks the application to queue it. The developer's code passes the arguments straight to the press scheduler, and a separate script cancels odd jobs afterward. By then paper may already be spent.

This is tool use: Claude supplies inputs for a function, and the application executes it. Anthropic's advice is to always validate tool inputs before execution, so the check belongs ahead of the scheduler call. In Python, the shop's own check could be:

```python
def validate_print_job(job):
    if job.get("paper") not in ("matte", "gloss"):
        return "paper must be matte or gloss"
    copies = job.get("copies")
    if not isinstance(copies, int) or copies < 1:
        return "copies must be a positive integer"
    return None
```

The job runs only when the function returns `None`. Streaming adds another reason to check: setting `eager_input_streaming: true` on a tool turns off the API's default buffering for it and changes the validation guarantee.